The Closing rule of `/math-proof:siege` (math-proof plugin) has the judge write ONE task file asking for a complete proof of exactly the missing statement, the chain's single unproved step, or an explicit counterexample to it. The file contains the statement verbatim as the summary gives it, and every prior result it may rest on, spliced in full with its proof from the answer files using cat or sed and never paraphrased. It also carries the chain's derivation of the [GOAL] and the judge's sketch, which the worker is free to discard.